With AWS credentials in shell variables, a developer can fetch a Managed Agents session's threads from Amazon Bedrock in one command. It reads `AWS_REGION`, `SESSION_ID`, `AWS_ACCESS_KEY_ID`, `AWS_SECRET_ACCESS_KEY` and `AWS_SESSION_TOKEN`, and curl signs the request with AWS SigV4:

```bash
curl https://bedrock.$AWS_REGION.amazonaws.com/anthropic/v1/sessions/$SESSION_ID/threads \
    -H 'anthropic-version: 2026-10-21' \
    -H 'anthropic-beta: managed-agents-2026-04-01' \
    --aws-sigv4 "aws:amz:$AWS_REGION:bedrock" \
    --user "$AWS_ACCESS_KEY_ID:$AWS_SECRET_ACCESS_KEY" \
    -H "x-amz-security-token: $AWS_SESSION_TOKEN"
```

The region appears twice, once in the host name and once in the signing string. The endpoint reached is List Session Threads, from the Claude API's Managed Agents API, which is in beta.